**Which tools does the Allo plugin expose for summary templates and for agents? I'd like the exact names.**

Each group has three tools on the Allo listing in the Claude marketplace. Allo is the plugin that handles SMS, call transcripts and recordings, and CRM (customer relationship management) contacts and deals from Claude. For summary templates, the names follow a create, get and delete pattern:

```
allo_create_summary_template
allo_get_summary_template
allo_delete_summary_template
```

The agent tools are:

```
allo_get_agent
allo_add_agent_knowledge_website
allo_delete_agent_knowledge
```

Two of the agent tools refer to agent knowledge, and their names are not symmetrical. The add tool, `allo_add_agent_knowledge_website`, ends in `website`, while the delete tool, `allo_delete_agent_knowledge`, has no such suffix.